If you can't remember whether an MCP (Model Context Protocol) server in Claude Code was added at `local`, `project` or `user` scope, you can ask the CLI rather than open `~/.claude.json` and `.mcp.json` to search for the entry. For a server registered under the name `claude-code-docs`, running `claude mcp get claude-code-docs` reports the scope holding its definition. The general form is `claude mcp get <name>`.